`anthropic.Anthropic()` called with no tracing arguments gives a Python SDK client whose `client.open_telemetry` reports the OpenTelemetry settings below. `enabled: True` means tracing is on, and `propagation: True` means the `traceparent` header is attached to requests so the Claude API can join the trace. `content_mode` is `metadata_only`, which leaves prompts and responses off the spans, and `max_content_bytes` is 750000. `ANTHROPIC_OPEN_TELEMETRY*` environment variables are merged into these settings. Tracing is in beta.

```python
{'propagation': True,
 'traces': {'enabled': True,
  'content_mode': 'metadata_only',
  'max_content_bytes': 750000}}
```